Guidance & Outlook fills one page of the earnings-analysis skill's report template in Anthropic's anthropics/financial-services repository. It states what guidance management provided, if any, compares it with prior guidance and with Street (Wall Street analyst) estimates, assesses whether it is achievable, and lists key assumptions. If guidance was provided, a table shows new guidance, old guidance, change and Street for revenue and EPS (earnings per share), and a brief "Our Take" assessment follows it.